Project tag reports in the Usage and Cost Analytics API, a beta feature for Claude Enterprise organizations, assign usage to the tag value that its claude.ai project had at the time the usage occurred. A project tag is a key and value label on a project, such as `cost_code` with `CC-4410`. Setting, changing, or removing that tag leaves earlier usage where it was already counted.